**I inherited a Claude Opus 4.1 client with a pile of beta headers. Do they all need to come along to Claude Opus 5.6?**

Several can go, since Claude Opus 5.6 needs fewer headers. From Claude Opus 4.1 code, remove `interleaved-thinking-2025-05-14`, `token-efficient-tools-2025-02-19`, and `output-128k-2025-02-19`. For code that starts on Claude Opus 4.5, the removals are `interleaved-thinking-2025-05-14` and `effort-2025-11-24`. One header is replaced instead of simply dropped, from either model: `fine-grained-tool-streaming-2025-05-14` becomes `eager_input_streaming: true` on each user-defined tool that needs fine-grained streaming. After the cleanup, any request that uses no beta feature should be sent with the SDK's standard Messages method.